**How an example MCP App appears in Claude Desktop**

An MCP App is interactive UI, such as a chart or map, that an MCP server renders inside a Claude conversation. Connecting one of the example servers to Claude Desktop is the first step, and the next is to prompt Claude to use it. With the customer segmentation example server connected, for instance, you can ask Claude to show you recent customer data. The MCP App then renders inline in the conversation. Claude may first ask for permission to display it.